An engineering manager responsible for a very large C and C++ product is scheduling a Claude Code launch. His main concern is whether the tool will move through that code dependably, and he wants to know what to put in place first.

Anthropic's May 2026 article on large codebases gives a precedent. One enterprise software company that Anthropic worked with deployed language server protocol (LSP) integrations org-wide before its Claude Code rollout, specifically to make C and C++ navigation reliable at scale. LSP integrations give Claude the navigation a developer has in an IDE, such as following a function call to its definition and tracing references across files. Anthropic says that without them Claude pattern-matches on text and can land on the wrong symbol. LSP is accessed through Claude Code's plugin layer and shouldn't be assumed to be automatic.